An advisor tool definition accepts two groups of fields in the Claude Messages API (beta header `advisor-tool-2026-03-01`), where it lets an executor model consult an advisor model. The first group is specific to this tool: `type`, `name`, `model`, `max_uses`, `max_tokens` and `caching`. The second is the set of generic properties available on any tool definition: `cache_control`, `allowed_callers`, `defer_loading` and `strict`, the last of which is covered under Structured outputs.